**Nobody here can tell me exactly what "routing" controls in our help desk. What do I have to pin down before Claude automates it?**

Investigate how the support team handles routing today, starting with three points. First, identify the criteria that determine which service level agreement (SLA) or service offering applies to a ticket. Second, establish whether routing decides the tier of support or the product specialist that receives the ticket. Third, learn how the team prioritizes tickets. Understanding the existing ticketing system is crucial before you automate it, and the more you know about how people handle cases, the better you can work with Claude on the task.